The Outlook model check for the Claude Office add-in, when run through a gateway, uses different model IDs from the Claude Sonnet 4.5 examples in the `claude-for-msft-365-install` setup guide. In the `gateway_api_format=bedrock` request, the ID is `us.anthropic.claude-opus-4-7` or `us.anthropic.claude-sonnet-5`, with no `-v1:0` suffix. In the `vertex` request, it is `claude-opus-4-7` or `claude-sonnet-5`, with no `@` date.